# Decision guide: archive a session or keep it when unpausing a self-hosted agent

Before you unpause an agent on a self-hosted Claude Managed Agents server, decide for each session whether it should survive. Archiving removes several risks, but it is permanent.

## What archiving prevents

- **A repeated tool call.** Once the next message arrives, a call that was interrupted can run a second time in a sandbox with the same `/workspace`.
- **A repeated model call.** If the last model call failed or returned empty, the next message can make the server retry it, and the agent can call tools before reading that message. A tool result that arrives late or twice can restart a failed model call too.
- **Work with outdated tools.** A session keeps the tool set it started with, so editing the agent's tools doesn't change it.
- **A turn continuing after a budget change.** A session stopped at its budget can pick up its turn when someone raises or removes that budget. Archiving blocks this and requires no new pause.

## What archiving costs

There is no undo. The session can also lose `/workspace` at the stack's next check, which can happen at once. Follow all the steps to stop the sandbox, copy the files, and archive last. With the built-in roles, a session can be archived during an administrator's pause only by an administrator.

## If you keep the session

| Risk | Alternative to archiving |
| --- | --- |
| Outdated tools | Update the session's tools while the agent is `paused`. |
| Failed or empty model call | Hold back your applications and your own workers until you end the unfinished turns. |

For a budget-stopped turn that must never continue, copy the session's files and archive it.